A postdoctoral chemist hears from a colleague that Anthropic has released something made for people who do research, and she wants to know what it is and whether it is a finished product yet. The app is Claude Science. Anthropic announced on June 30, 2026 that Claude Science, a new app for research work, was available in beta. The announcement calls it "a workbench for scientists". Beta is the label on that release, so she should plan around a beta version when deciding how to try it. By Anthropic's description, the app gathers the tools researchers use most, produces auditable artifacts, and runs jobs on the researcher's own compute.